A pet boarding app's backend looks for the new Slack channel's ID at the top of a failed response and finds nothing. The value sits two levels deeper. A channel setup error from the Claude Tag API (beta, Claude Enterprise organizations only) means that the channel was set up but its settings weren't applied, and it looks like this:

```json
{
  "type": "error",
  "error": {
    "type": "invalid_request_error",
    "message": "settings.model: must be a model the organization is offered",
    "details": {
      "error_code": "slack_channel_set_up_settings_refused",
      "slack_channel_id": "slch_011CZkZmRt4vNq8sHbYw2KdX"
    }
  },
  "request_id": "req_018EeWyXxfu5pfWkrYcMdjWG"
}
```

The top level holds `type`, `error`, and `request_id`. Inside `error` are `type`, `message`, and `details`, and `details` holds `error_code` and `slack_channel_id`. The backend should read `error.details.slack_channel_id`, and shouldn't rely on it when the code is `slack_channel_set_up_settings_conflict` (`409`).